Popcorn, a phone-calling plugin for Claude, is described in its Claude marketplace listing as handling more than a single local call. The listing says that Popcorn "can call in another language, timezone, or schedule multiple calls at once." Those three abilities are the listing's own claim: a different language, a different timezone, and several calls scheduled together.